**Was Claude Opus 4.8 retired? My fast requests fail.**

*I send `speed: "fast"` to `claude-opus-4-8`, and it began returning errors around the end of November. I figured the model was shut down.*

Claude Opus 4.8 is still available. What was removed, on November 30, 2026, is fast mode for that model, so a request to `claude-opus-4-8` that includes `speed: "fast"` now returns an error.

You have two ways out, depending on which you care about more. If you want to remain on Claude Opus 4.8, delete `speed` from your requests to it. If fast mode matters more, migrate to Claude Opus 5.5 and leave `speed: "fast"` in place.